Two roles are separated when an agent runs in the Claude Managed Agents beta: causing work to happen and keeping track of how far it has come. Execution is driven by events, for example a `user.message` that delegates a task. Progress tracking belongs to the resource that receives those events and moves through statuses such as `running`, behaving as a state machine. That resource is the session.